The Claude API's beta Update Federation Rule endpoint re-checks the tenant-identity requirement on every update of a rule whose issuer is GitHub Actions, GitLab, Buildkite, Terraform Cloud or Google. If the stored `match` does not yet constrain tenant identity (through an identity-bearing claim, a tenant-pinning subject prefix, or a CEL condition on an identity claim), any update must include a conforming `match` in the same request. Renames and description changes are no exception.

```json
{
  "name": "prod-deploy-pipeline",
  "match": {
    "condition": "claims.repository_owner == 'YOUR_ORG'"
  }
}
```